To join a session, a Zoom Video SDK iOS app needs its session fields settled in advance: `sessionName`, `userName` and the role type. It also needs a session JWT token that the backend generates, while the SDK Key/Secret, which are the Video SDK app credentials, stay stored on the server side. These requirements come from the credentials step of the Video SDK iOS 5-Minute Preflight Runbook, shipped with the partner-built Zoom plugin in Anthropic's knowledge-work-plugins GitHub repository.